**When AWS credentials replace `ANTHROPIC_API_KEY`**

A developer who authenticates to the standard Claude API with `ANTHROPIC_API_KEY` cannot assume that the key covers every route to Claude models. One route calls for AWS credentials instead, either passed in directly or obtained from AWS credential providers, and that route is Amazon Bedrock. In the recorded run of the Claude Cookbook's retrieval augmented generation guide, published July 2, 2024, the Claude 3.5 Sonnet judge rejected an answer about Bedrock because it described the API key rather than AWS authentication.